# Troubleshooting: Claude Code spend appears as "Not in a project"

**Symptom.** An organization on Claude Enterprise uses project tags (beta), the labels that group project spend by code. A team's Claude Code usage lands under "Not in a project" in the Spend by project report.

**Cause.** That row holds all spend outside a project, including Claude Code sessions with no project set. Claude Code offers no project picker and gives no warning when the setting is missing.

**Checks, in order.**

1. *Version.* Reporting for Claude Code in the terminal or on desktop needs Claude Code 2.1.305 or later, or Claude Desktop 3.6556.1 or later. Cowork tasks on the computer need that same Desktop version, plus one project picked for the task.
2. *Setting.* Open the project in Claude, copy the ID after `/project/` in the URL up to any question mark, and add it to `.claude/settings.json` in the repository, or to `~/.claude/settings.json` to cover all repositories:

```json
{ "attributionProject": "PROJECT_ID" }
```

3. *Trust.* A repository-level setting only takes effect after the user trusts the folder when Claude Code asks.
4. *Syntax.* The file has to remain valid JSON, since one stray comma can break Claude Code on that computer.

**Related symptoms.** "No tag value" means something different: the spend is in a project, but the project had no value for the selected tag. A freshly added tag takes about two hours to apply, usage in that gap may stay under the earlier tag or none, and earlier spend is not moved to the new tag. A project that is missing altogether had no usage in the chosen dates.